**We can't use `tool_choice` here. How do I still get consultations, and how would I know it worked?**

Prompt for them, then count. Forcing the beta advisor tool fails with a 400 when the executor model rejects forced tool use or the request uses manual extended thinking. The prompting route depends on the executor:

- **Non-Opus executors:** use the mid-conversation nudge, a short user message reminding the model that it hasn't consulted the advisor yet. In Anthropic's testing it raised Claude Haiku 4.5 pass rates by roughly 7 percentage points.
- **Opus executors:** skip the nudge and use Opus-specific prompting to increase advisor calls.

No prompt guarantees a call. Measure how often responses contain a `server_tool_use` block whose `name` is `"advisor"`.